**`extraKnownMarketplaces`, `enabledPlugins` and `autoUpdate` in a company rollout**

`extraKnownMarketplaces` and `enabledPlugins` are the Claude Code managed settings that an administrator uses in a company-wide plugin rollout to register a marketplace and turn its plugins on for everyone. The administrator also sets `autoUpdate` in managed settings. Adding `"autoUpdate": true` to the marketplace's `extraKnownMarketplaces` entry enables background auto-update, the unattended refresh of marketplaces and installed plugins, for everyone who receives those settings.